**Resend, don't rewrite**

After a pause, it is tempting to rework the request or to answer a tool call that Claude finished writing. Neither belongs in the continuation. The client sends the same request again and limits its edits to the fields that can change. Any complete `tool_use` block is returned with no `tool_result` attached, and the container ID is passed along when a response of the turn returned a `container`. These rules define the resuming request in Resumable Messages, a beta feature of the Claude API.